# Comparing `429` and `503` in the Plugins API

Both statuses ask a client of the Plugins API, which serves Claude Enterprise organizations, to come back later. They differ in cause, in the signal they carry, and in what a repeat can mean.

| | `429 Too Many Requests` | `503` |
| --- | --- | --- |
| Typical cause | A rate limit was exceeded | Usually a temporary failure |
| How long to wait | The seconds given in `retry-after` | Backoff, with your own cap on attempts |
| Retry condition | Wait, then retry | Only if the request is safe to repeat |

**What else produces `429`.** Uploads, served-version changes, and validations can receive it, with `retry-after`, during a brief shortage of service capacity. An upload also receives it once the organization passes its content-scan rate. No separate code path is needed, since the handling is identical.

**Which limit the headers describe.** The `anthropic-ratelimit-requests-*` headers report the limit that applies to the request. For marketplace validation that is its 10-per-minute limit. On a `429` it is the limit that did the refusing.

**A `503` you can prevent.** Installation settings control who can use a plugin. When several writes to one plugin's settings arrive together, some may come back as `503` with `x-should-retry: true`. This is independent of the rate limits. Serialize those writes per plugin, and resend a refused one after a second or two.

**A `503` followed by `404`.** Deleting a plugin or removing an installation setting may have gone through even though the client saw `503`, `500`, or no response. The repeat then returns `404`. With the right IDs in the request, that outcome means the work is done.